**An activity feed that pairs results with the wrong step**

A customer support dashboard shows what a Claude Managed Agents agent is doing. Its code assumes that a tool result directly follows its call. After the team let the agent reply to customers during slow order lookups, the feed began attaching results to unrelated entries.

The cause is event order under async tools, the beta feature on select models enabled with `async_tools` set to `{"type": "enabled"}` at session creation. A call that runs emits the same types of events as in any other session, so the dashboard already knows those types. Events from the agent's other work, however, can now come between a call and its result.

The team removes the assumption that the two are adjacent. They also drop a plan to display the scripts that the agent writes to call tools, since no event shows a script or its output.